### Can I create a Claude Tag credential now and supply the secret later?

*I'd like to set up placeholder credentials on a Claude Tag Bundle with only a name, and fill in the rest next week.*

That won't work. An add request must include `display_name`, `allowed_hosts` and `auth`, the object carrying the secret and settings for the credential's type. Only `path_prefixes` is optional. The request succeeds or fails as a whole: should the API refuse a single field, it stores nothing, so no half-built credential is left to finish. For the name, `display_name` must be a string on one line, must not be blank, and must not contain `sk-ant-`. The Claude Tag API is in beta, with access restricted to Claude Enterprise organizations.